# FAQ: why a metric is missing from a Claude Code self-hosted runner

In a self-hosted environment (public beta on Team and Enterprise plans), runners execute Claude Code cloud sessions on your hosts. Some of their Prometheus series exist only under certain conditions.

**Am I scraping the right process?**
A runner serves `GET /metrics` on the same port as its `/healthz`, and its series start with `claude_code_self_hosted_runner_`. The autoscaling orchestrator has its own `/healthz` port and serves its own series at `GET /metrics` there.

**Why is there no secret expiration series?**
`claude_code_self_hosted_runner_environment_secret_expiration_timestamp_seconds` requires v2.1.346 or later and is absent on a runner started with a work order. Where it exists, it is the Unix time when the environment secret expires. Create a replacement on the environment's **Configuration** tab before that moment, since an expired secret can't register any runner.

**Why are the work order timings missing?**
Both apply to on-demand runners on Claude Code v2.1.330 or later. `claude_code_self_hosted_runner_order_to_registered_seconds` runs from Anthropic issuing the work order to accepting the registration. `claude_code_self_hosted_runner_order_to_first_session_seconds` runs from the work order to the assignment of the runner's first session, and it is absent on a standby runner that `--min-idle` starts.

**Why does a locked runner show no account?**
`claude_code_self_hosted_runner_locked_account{email}` needs two things: the runner has locked to a user, and a session token carrying an `act.email` claim has been issued. Session tokens for a Claude Tag agent carry no `act.email`, so a runner locked to one omits the series. When the series is present, the label holds the account email. With a broadly readable metrics store, hash or drop the label at scrape time, for example through Prometheus `metric_relabel_configs`.